**Seeing `idp_hint=claude` on some authorization requests from Claude but not others. What does it mean?**

It records which option the person picked in the dialog box that Claude shows while they add your connector. This belongs to the signing in with Claude beta, so the parameter can change.

- **Continue with Claude** puts `idp_hint=claude` on the request. Claude is asking you to sign the person in with Claude and bypass your login form.
- **Use a different login** sends the request without the parameter.

A request that carries it looks like this, where `CLAUDE_CLIENT_ID` is the client ID your server uses for Claude, not your OAuth app's client ID:

```text
https://auth.example.com/authorize?response_type=code&client_id=CLAUDE_CLIENT_ID&...&idp_hint=claude
```